A university's IT specialist is planning a lecture tool that signs in to Zoom, places a meeting inside a course page and picks up live transcripts. Several skills apply, and she wants to know which order they should run in.

The partner-built Zoom plugin for Claude, in the anthropics/knowledge-work-plugins GitHub repository, fixes that order in its reference "Interview Answer: Routing with zoom-general". The instruction is to execute in this sequence:

```
zoom-general -> auth -> core product -> events/media
```

Triage in `zoom-general` comes first, authentication second, the main product third, and events or media last. Applied to the lecture tool with the reference's routing list, the chain starts at `zoom-general`, moves to `zoom-oauth` for auth and scopes, continues to `zoom-meeting-sdk` for the embedded meeting, and ends at `zoom-rtms` for the live transcripts.